**The EFS path with no customer eligibility check, and its limits**

Among the ways to offer Enterprise Frontier Safeguards (EFS) to customers, one skips per-customer eligibility. EFS places safety data for Claude traffic in a bucket that the platform or the customer holds, and for customer traffic it is a beta feature on select models.

All paths share a starting point: the platform accepts the terms, connects a bucket and creates workspaces, once per organization. The path then depends on two answers. The first is whether end users can send open-ended prompts and get open-ended output. A yes makes the offering promptable, and the classification bears on which customers must be eligible. The second is who holds the key and bucket.

When the first answer is no and the platform keeps the key and bucket, Claude Platform requires no eligibility check. The company uses one user profile, an API record that lets Anthropic tell an application's requests apart, for the entire application. This does not carry over automatically to cloud platforms. There, including on Claude Platform on AWS, the company must ask its account team first.

Where the product runs also decides which instructions apply. The main setup steps assume Claude Platform. Claude Platform on AWS and Claude Models on Google Cloud (Anthropic managed) use the setup for other platforms. Amazon Bedrock and Claude Models on Google Cloud (Google managed) each have dedicated steps, and both support Claude Fable 5.2, Claude Fable 5.1 and Claude Fable 5. On any other platform where EFS can be offered, the contact is the cloud provider's account team.